**Q: If I leave `access` out when attaching a memory store, what do I get?**

You get `read_write`. In Claude Managed Agents (beta), that is the default for the `access` field on a session's `memory_store` resource, and the other supported value is `read_only`.

The setting is enforced at the filesystem level on the mount, the sandbox directory where the store appears. A `read_only` mount rejects writes. On a `read_write` mount, writes produce memory versions, which are immutable records of each change, attributed to the session that made them. Omitting the field therefore lets the agent modify the store, so set `"access": "read_only"` explicitly when it shouldn't. On Amazon Bedrock, the agent reaches a store through service-run memory tools rather than a mounted directory.